**Decision guide: getting a finished design out of Subframe**

Subframe, a plugin in the Claude marketplace, lets a user design and edit UI on a canvas that appears in chat. Its listing presents it as a free Figma alternative for creating or redesigning dashboards, websites, and web and mobile app screens. Once a design is ready, there are two ways to take it further, and the choice depends on what happens next.

**If the design should become working software, use a coding agent.** A coding agent can implement the design in your codebase. Subframe is itself a visual design tool built on HTML and CSS, but the implementation is not tied to plain HTML. Any frontend stack is possible, with React, Vue and plain HTML among them, and the result can be styled with Tailwind or CSS.

**If someone only needs to see the design, export it.** Subframe can export either a whole page or a single component. The available formats are PNG, JPG and PDF.

| Goal | Route | Options |
|---|---|---|
| Build the interface | Coding agent works in your codebase | Any frontend stack, including React, Vue or plain HTML; Tailwind or CSS |
| Share the design with someone | Export a page or component | PNG, JPG or PDF |

Both routes start from the same designs. The listing describes those as mobile and desktop app screens and websites that reflect the user's taste rather than "generic AI slop."